Daniel starred an old coding session in the desktop app so that he could return to it. One morning it is gone. His teammate, whose laptop has been signed out for weeks, still has much older sessions.

Both outcomes fit how Claude Desktop behaves when the organization has the HIPAA configuration applied, a setting on Claude Enterprise plans. Claude Desktop can delete local Code tab sessions that have been inactive for longer than `cleanupPeriodDays`, and starring a session does not exempt it.

The deletion happens only under three conditions at once: Claude Desktop is running, it is online, and it is signed in to the organization as the developer who owns the sessions. Daniel's app met all three. His teammate's did not, so nothing was deleted there. Administrators shouldn't count on this cleanup for computers that are offline or signed out.